Mei runs a data pipeline for a weather-analytics team. Her rule says tokens last an hour, yet the access token she received expired after ten minutes.

In the `anthropic_federation_rules` data source of the Anthropic Terraform provider (public beta), `token_lifetime_seconds` is the lifetime in seconds of access tokens minted via a federation rule. Minted tokens are capped, however, at:

```
max(60, min(this value, 2 × remaining assertion validity))
```

The cap depends on how long the assertion presented in the exchange still has to live. With a value of 3600 and an assertion valid for 300 more seconds, the smaller of 3600 and 600 is 600, so the cap is ten minutes. With only 20 seconds of validity left, the inner figure is 40 and the cap becomes 60 seconds. To reach the full hour, the assertion needs at least 1800 seconds remaining.